Not every promotional credit can cover usage that a Claude API product charges to a customer's Claude Platform organization. Anthropic says that some promotional credits can't pay for such customer-billed requests. The restriction applies to linked billing, the feature that lets a product bill its customer's organization with no API key to paste, available in beta as of November 17, 2026.